The starting config of a breakout, the set of values an author writes in `config.py` for an agent scenario in Anthropic's agent-sdk-workshop repository, has two requirements. It should work out of the box, meaning it runs and produces plausible output. It should also be intentionally imperfect, so that attendees can make the agent better through changes such as adding a sub-agent or adjusting the prompt.